**`tool_result` for a search tool in the Claude API**

A `tool_result` is how an app answers when Claude calls the app's search tool. After running the search, the app adds another user message whose `tool_result` contains a `search_result` block for each document found, then sends the conversation back to Claude. That `tool_result` can't contain anything else, such as text. Each block inside it has this form in Python:

```python
{
    "type": "search_result",
    "source": "help.example.com/refunds",
    "title": "When you get your refund",
    "content": [
        {"type": "text", "text": "Refunds arrive within 5 business days."}
    ],
    "citations": {"enabled": True},
}
```